Heavy agent traffic on the Claude API is a reason to ask about custom pricing, and Anthropic's enterprise sales team handles those arrangements. University labs and other researchers can ask too, as academic and research discounts might be offered. For high-volume users in general, any reduction is settled individually through negotiation rather than by usage tier. That possible reduction is called a volume discount.